Setting up a first Claude Code routine, the feature described as letting Claude Code read a repo and open a pull request before its developer opens a laptop, takes a single command. That claim appears in the description of the Code with Claude session on building a proactive agent workflow, which tells attendees that just one command will separate them from a first routine when they leave. The command it names is:

```
/schedule
```